A short-story writer's agent submits manuscripts through magazine portals but has no way to attach the document.

In Claude's browser use tool, four members are disabled by default and appear only once enabled: `file_upload`, `read_console`, `read_network` and `javascript_exec`. The `configs` field of the toolset entry turns one on:

```json
{
  "type": "browser_toolset_20260801",
  "configs": {
    "file_upload": { "enabled": true }
  }
}
```

`file_upload` sets the files on a file-input element, identified by a reference such as `[ref_2]`. It needs at least one of two inputs and may use both: `paths`, for files on the filesystem of the executor (the application code running the browser), and `document_ids`, for documents that the application has staged.

Web pages can carry text written to manipulate Claude, so leave `file_upload` disabled unless the task needs it, as this one does.